**Q: I'm new to the Model Context Protocol. If my MCP server holds restricted data, at what layer does MCP deal with who is allowed to call it?**

MCP handles this at the transport level. Its authorization capability lets an MCP client send requests to a restricted MCP server on behalf of a resource owner, the party whose protected resources are being accessed. The MCP authorization specification, version 2026-07-28, defines how that authorization flow works for HTTP-based transports, so a restricted server reached over HTTP is the case it describes. Servers that run over the STDIO transport are treated differently: they should not use this flow and should get their credentials from the environment.